# Worked Example: Reading the `warn-env-file-edits` Hookify Rule

Anthropic's hookify plugin reads rules from markdown files with YAML frontmatter, stored as `.claude/hookify.{rule-name}.local.md`. Each file defines patterns to watch for and a message to show on a match. The plugin's writing-hookify-rules skill uses this rule to demonstrate multiple conditions:

```markdown
---
name: warn-env-file-edits
enabled: true
event: file
conditions:
  - field: file_path
    operator: regex_match
    pattern: \.env$
  - field: new_text
    operator: contains
    pattern: API_KEY
---

You're adding an API key to a .env file. Ensure this file is in .gitignore!
```

**The name.** `warn-env-file-edits` follows the skill's advice for this required, unique identifier. It is kebab-case, it describes the behavior, and it opens with one of the suggested verbs (warn, prevent, block, require, check).

**The conditions.** A complex rule carries a `conditions` list where a simple one would carry a single `pattern`. Each item supplies a `field`, an `operator` and a `pattern`, and every item has to match before the rule fires. Three cases show the effect:

1. An edit to a path ending in `.env` whose new text contains `API_KEY` satisfies both conditions, so the rule triggers.
2. An edit to a `.env` file without `API_KEY` fails the second condition, and nothing is shown.
3. Text containing `API_KEY` in a file whose path does not match `\.env$` fails the first condition.

**The message.** The markdown after the frontmatter is shown to Claude on a match. Here it states what was detected and gives a practice to follow. The skill's fuller guidance also recommends explaining why the behavior is problematic and using formatting such as bold and lists.